**Worked example: a customer-managed key is disabled by mistake**

An organization on Claude Platform has a workspace with a customer-managed key (CMEK), which is a key held in its own AWS KMS account that Anthropic uses to encrypt the workspace's data. It got access through Enterprise Frontier Safeguards, a beta offering, and the key took effect long ago. At 09:00 an engineer disables the key during a cleanup.

Traffic may look healthy at first. Requests can still succeed for up to an hour after the key is disabled, so failures may begin as late as about 10:00. From then on, requests to the workspace fail.

For this event Anthropic usually sends an email, and on Claude Platform it goes to the organization members who can manage encryption keys. Had the same mistake happened on Claude Platform on AWS or on Claude Models on Google Cloud (Anthropic managed), the usual recipient would instead be the person who completed the organization's setup.

At 11:00 a key administrator re-enables the key, which is the fix for a disabled key. The team then has some cleanup of its own. Requests that failed during the gap aren't retried, so it resubmits the work it still needs. Retention periods didn't pause either; they kept counting while the key was off.

Recovery was possible because the engineer disabled the key. If the cleanup had deleted it, there would have been no way to reverse that.